**Q: There's a `diff:viewDetails` line in my Claude Code `keybindings.json` from a while back. Is it dead now?**

It still works. Before v2.1.283, the file list in the diff viewer ignored `Select` bindings, and `Enter` opened the selected file's diff through a separate action called `diff:viewDetails`. That job now belongs to `select:accept`, one of the Select actions used by generic lists. An existing binding to `diff:viewDetails` keeps working in the file list as `select:accept`, so no edit is required.

For a new binding limited to that list, put `select:accept` in a `DiffDialog` block. Keep in mind that this is Claude Code's earlier diff viewer, which `/diff` opens outside fullscreen rendering after you disable the `cc-plugin-diff` mod in `/plugin`.